Channels in Claude Code (research preview) are MCP servers that push events to Claude, and what sets them apart is where the event lands. A channel delivers it into the Claude Code session that you already have open. Other kinds of integration behave differently: some spawn a fresh cloud session, and others wait until they are polled. A channel does neither, which also means that its events arrive only while your session stays open.